**Staff who never quit the app**

At a logistics company, dispatchers leave Claude Desktop on third-party (3P) open for days. Marcus, the administrator, has been emailing everyone to restart whenever he pushes a policy change, and half of them ignore him.

The app can do the chasing itself. While running, it re-checks on an interval set by `configRecheckIntervalMinutes`, 10 minutes by default, and notices a changed managed configuration, meaning an MDM profile, registry policy, or Linux managed file. For most settings it then prompts the user to restart, and it requires the restart after `relaunchEnforcementHours`, which defaults to 24 hours. The same re-check and restart window apply when a bootstrap server, a server that devices fetch their configuration from, returns a changed response.

Marcus should first confirm app versions, because the re-check of a managed configuration requires Claude Desktop 1.46388.1 or later.